**Grafana silence endpoints: `silences` and `silence/{id}`**

`/api/alertmanager/{am}/api/v2/silences` lists silences with `GET` and creates one with `POST`, where `{am}` is `grafana` or an external Alertmanager datasource UID. The singular path `silence/{id}` fetches one silence with `GET` and expires it with `DELETE`. Timestamps in the create body are RFC-3339. The grafana-api skill in `anthropics/claude-tag-plugins` shows the body keys:

```
POST /api/alertmanager/{am}/api/v2/silences
{"matchers":[{"name","value","isRegex","isEqual"}],"startsAt","endsAt","createdBy","comment"}

DELETE /api/alertmanager/{am}/api/v2/silence/{id}
```